**Getting a plan before any worker runs**

An orchestrator-workers system needs a plan of subtasks before it can delegate anything, and the Claude Cookbook's Python recipe (dated December 19, 2024) gets that plan from exactly one LLM call. The task text and the unpacked context dictionary go into the planning template, and the finished prompt is sent to Claude through the `llm_call` helper, which returns text.

```python
orchestrator_input = self._format_prompt(self.orchestrator_prompt, task=task, **context)
orchestrator_response = llm_call(orchestrator_input, model=self.model)
```

These two lines form step 1 of the `process(task, context)` method on the `FlexibleOrchestrator` class.